A test that stops compiling can normally be repaired on the branch that broke it, but two folders in the `anthropic-sdk-csharp` repository don't allow that. The `detect-breaking-changes` check builds `main`'s version of them and ignores the branch's version. For this reason the `CLAUDE.md` guide for Anthropic's official C# SDK tells contributors to place hand-written tests elsewhere, admitting only the `*MultiClientTest` wrappers that subclass generated service tests. The folders in question are `Services/` and `Models/`.